The prompt improver is a feature of the Anthropic Console, introduced on October 14, 2024, that takes a developer's existing prompt and has Claude refine it automatically with advanced prompt engineering techniques. Anthropic describes it as ideal for two situations: adapting prompts that were originally written for other AI models, and optimizing prompts that a developer wrote by hand.